A setup script that registers an encryption key, validates it in a separate call and then attaches it must drop the middle step on Claude Platform on AWS. Attaching the key to a workspace is what validates it on that platform, which offers no validate endpoint for CMEK (customer-managed encryption key) external keys. Registration and attachment are possible in the Claude Console too, as an alternative to the Admin API.